**Which DataRobot skill matches which job**

Taking an AI agent from design through simulation to deployment on DataRobot falls to `datarobot-agent-assist`, while `datarobot-agent-assist-build` handles designing, building, coding and deploying. Adversarial testing before deployment belongs to `datarobot-agent-assist-simulate`. Configuring an agent application's LLM integration is the job of `datarobot-agent-llm-selection`. CI/CD pipeline setup is covered by `datarobot-app-framework-cicd`, and dataset upload and validation by `datarobot-data-preparation`. All six appear in the Claude marketplace listing for one plugin, DataRobot Agent Skills.